An aquarium's visitor-guide project has many agents, and its developer added `--format raw` to an `ant` CLI list command hoping for unquoted names. The output turned out to be JSON, and later pages of results were missing.

`--format raw` prints the raw JSON bytes of the response body and doesn't auto-paginate. On a list endpoint, it also changes the target of `--transform`, the flag that reshapes output with a GJSON path. The path runs against the pagination envelope, the wrapper around the items, rather than against each item.

The similarly named `--raw-output` does a different job: it strips the JSON quotes from string results, like `jq -r`. For whole items that a script can parse, use `--format jsonl`, which prints one item per line. Agents are a beta resource:

```bash
ant beta:agents list --transform "{id,name,model}" --format jsonl
```